**Q: My authorization server downloads a client's metadata document during MCP authorization. It's just an outbound fetch, so there's nothing to secure there, right?**

That fetch deserves attention. Under version 2026-07-28 of the Model Context Protocol (MCP) authorization specification, an authorization server that fetches Client ID Metadata Documents SHOULD take Server-Side Request Forgery (SSRF) risks into account. MCP treats this as part of protecting the authorization server against abuse. For the details of the threat, it points to the OAuth Client ID Metadata Document specification, in the part titled "Server Side Request Forgery (SSRF) Attacks." The SSRF item is a SHOULD, but it sits inside a broader MUST: servers implementing these documents must consider the security implications in Section 6 of that specification.